**Troubleshooting: three surprises with Claude Managed Agents**

Claude Managed Agents is built around agents, which are reusable, versioned configurations (model, system prompt, tools, MCP servers, skills), and sessions, which run tasks with an agent referenced by ID.

**"Our request to `/v1/agents` carries no beta header. Does it need one?"**

It does. Agent configurations require `managed-agents-2026-04-01`, so add that value and check its spelling, including the date. A beta header is how Claude Platform opens up an experimental feature or a new model capability that has not yet joined the standard API.

**"We switched to a different model, hoping to leave beta."**

Changing the model has no effect on this. Beta status holds for agent configurations whichever model powers the agent, whether that is `claude-opus-5-6`, `claude-haiku-5-5` or another. Keep `managed-agents-2026-04-01` in place after the switch.

**"We archived the agent, and the session transcripts are still there."**

Archiving and transcript deletion are separate matters. In the Python SDK, with `client` as the SDK client and `agent` as an existing agent, an archive call looks like this:

```python
archived = client.beta.agents.archive(agent.id)

print(f"Archived at: {archived.archived_at.isoformat()}")
```

The call makes the agent read-only and cannot be undone. New sessions can no longer reference the agent, while existing sessions continue to run. Transcripts belong to sessions, which hold state, and they persist up to the point when you delete them. To get rid of the transcripts, delete them as a step of its own.